The Members page in the Claude Console, at platform.claude.com/settings/members, is where an Admin can add a person directly to the organization. This method is called Admin invitation. It is an alternative to organization discovery, in which people signing up with a business email address find the organization themselves and ask to join. An email invitation from an Admin or existing member is a further way in.